Lucia runs the network side of a project in which her team set up a tunnel for its MCP (Model Context Protocol) tooling, and she is writing a handover note with a history of its setup. Her shell history has gaps, but Anthropic's Compliance API logs MCP tunnel events in `GET /v1/compliance/activities`. She passes these values to `activity_types[]`:

- `tunnel_created` and `tunnel_archived` for an MCP tunnel being created or archived.
- `tunnel_certificate_added` and `tunnel_certificate_revoked` for an inner-TLS CA certificate added to or revoked from a tunnel.
- `tunnel_token_minted` and `tunnel_token_revoked` for an access token for MCP tunnels being created or revoked.
- `tunnel_token_revealed` for the tunnel's Cloudflare connector secret being revealed to the caller.

The `activity_types[]` filter cannot be combined with `exclude_activity_types[]`, so Lucia lists the types she wants and uses no exclusions.